Before a regional dinner, an events coordinator needs a guest list: people's names, job titles, email addresses, home cities and the companies they work for, all pulled from the CRM.

Salesforce's `Contact` object holds those details. Its common fields, as listed in the salesforce-api skill reference in the anthropics/claude-tag-plugins repository, are `FirstName`, `LastName`, `Email`, `Phone`, `Title`, `AccountId`, `OwnerId` and `MailingCity/State/Country`.

The company name is not on that list, but `AccountId` is a standard lookup to the `Account` record. In SOQL, the Salesforce query language, a standard lookup drops its `Id` suffix and becomes a dot path, so `AccountId` gives `Account.Name`:

```
SELECT FirstName, LastName, Title, Email, MailingCity, Account.Name
FROM Contact
ORDER BY LastName
```

The coordinator sends this as the `q` parameter of `GET /query` and reads the rows from `records[]` in the response.